Which scope does an endpoint want? When a program calls one of the APIs that manage a Claude organization and its Admin API key doesn't hold a required scope, the failed response answers that question by listing the scopes accepted by the endpoint in its error message. The status that accompanies this missing-scope failure is `403 Forbidden`.